**Why would anyone declare a Claude tool runner with `let` instead of `const`?**

The variable gets reassigned on a retry. In the Anthropic TypeScript SDK (`@anthropic-ai/sdk`), the object returned by the beta method `client.beta.messages.toolRunner` can be iterated only once. When a streamed turn fails and you want to send it again, you build a replacement from `runner.params`:

```typescript
let runner = client.beta.messages.toolRunner({
  model: "claude-opus-5-6",
  max_tokens: 64000,
  tools: [getWeather], // a tool made with betaZodTool
  messages: [{ role: "user", content: "What's the weather in Paris and London?" }],
  stream: true,
});

// later, in the catch block of the retry loop
runner = client.beta.messages.toolRunner({ ...runner.params });
```

`runner.params` holds the conversation so far, so tool calls that already completed are not executed a second time. The failed turn was never appended to that conversation, which means the new runner simply sends it anew. Cap consecutive failures, and rethrow `Anthropic.APIError` instead of retrying it.